Five trigger phrases are tied to Unreal Engine work in the Zoom plugin found in Anthropic's `knowledge-work-plugins` repository: "meeting sdk unreal", "zoom unreal sdk", "unreal zoom wrapper", "blueprint zoom sdk" and "unreal meeting integration". They are listed under the `triggers` field of a skill whose metadata also includes this line:

```yaml
user-invocable: false
```

The skill that carries both the phrases and that setting is `zoom-meeting-sdk-unreal`, which covers the Zoom Meeting SDK for Unreal Engine.